A fitness coaching app tags each member's record in the Claude API with small labels like `plan` and `trial`. Aiko, its developer, sends an update without `trial` when a member subscribes, expecting the label to disappear. It is still there afterward.

The labels live in the `metadata` of a user profile, the API's record of an entity that a platform serves. In the beta Update User Profile endpoint, `POST /v1/user_profiles/{user_profile_id}`, `metadata` is a map of string key-value pairs that gets merged into what is already stored. Keys in the request overwrite existing values, and keys missing from the request are left unchanged, which is why `trial` survived. Removing a key takes setting its value to an empty string:

```json
{"metadata": {"plan": "annual", "trial": ""}}
```

This body sets `plan` to `annual`, deletes `trial` and leaves any other stored keys alone.